**Finding the subagents of Anthropic's Email Agent demo**

When Claude works in Anthropic's Email Agent demo and needs the project's subagents, a line in the project instructions gives their location. That line is in `email-agent/CLAUDE.md`, the file of instructions for Claude in this demonstration email client from the `claude-agent-sdk-demos` repository on GitHub. It states that "the subagents are in @agent/.claude/agents". The directory it names is `agent/.claude/agents`, written in the file with a leading `@`.